**A `basic` credential in our Claude Tag Bundle has no unusual settings, yet `read_only` is `true`, and Claude doesn't seem able to use it either. Are the two related?**

They probably are. The Claude Tag API (beta, Claude Enterprise organizations only) treats a Bundle credential as read-only when Claude can't use it because it is waiting for approval or isn't enabled in claude.ai. Since `basic` is a type that the API supports and you see no special settings, that is the remaining listed cause.

Look at the credential's approval and enabled state in claude.ai. While it's read-only, API reads succeed, but an update or delete returns `400` with `credential_read_only`, so any change or deletion has to be made in claude.ai.